**Q: What actually changes in Claude Code once I'm signed in through my company's Claude apps gateway? I'm curious why a teammate in another group sees different models than I do.**

Three things take effect after you sign in to a Claude apps gateway. The Claude Code model picker shows the models in your `availableModels` allowlist. Managed settings, the policy your organization delivers through the gateway, apply at startup and then refresh hourly. Usage telemetry routes to your organization's own collector.

The difference with your teammate can come from group membership: the gateway maps identity provider groups to model allowlists and managed settings policies, and it enforces model access server-side. People in different groups can therefore see different models in the picker.